**`typ`, `aud`, `exp`, `jti` and the signature of a grant**

`typ`, `aud`, `exp` and `jti` each have a required state in a workload authorization grant, the JWT signed by a self-hosted Claude Managed Agents deployment. On each request the authorization server confirms:

- `typ` header: `oauth-wag+jwt`.
- `aud`: holds the authorization server's own issuer URL.
- `exp`: has not passed.
- `jti`: is new.

It also verifies the signature, which must be `RS256`, `ES256`, `ES384`, or `ES512` under the key set that the server trusts for the grant's `iss`.